**What does "unified Claude" actually mean? Is it a new app I have to pick?**

Unified Claude brings chat and Claude Cowork together. The practical change for members is that they no longer choose between chat and Claude Cowork, so it removes a choice you used to make. Anthropic's Claude changelog says this holds on web, desktop, and mobile. The changelog describes the change in its entry on Claude Enterprise, where unified Claude became on by default for eligible existing organizations whose admins hadn't turned it on or off. If you belong to one of those organizations and your role receives unified Claude, you stop deciding between chat and Claude Cowork on all three of those surfaces.